**Q: Bedrock Mantle with anthropics/commerce-agents: which client, credentials and SDK version?**

Pass `AsyncAnthropicBedrockMantle` as the `client` of `ShoppingAgent`. Mantle is the AWS Bedrock endpoint that speaks the Messages API, and the client uses the standard AWS credential chain. Model ids take the `anthropic.` prefix, as in `anthropic.claude-haiku-4-5` for `memory_model`. The repository's packages declare `anthropic>=0.91`, the release that adds `AsyncAnthropicBedrockMantle`, which is the newest of the client classes in the deployment guide's examples.

```python
from pathlib import Path

from anthropic import AsyncAnthropicBedrockMantle
from shopping_agent import ShoppingAgentConfig
from shopping_agent_runtime import ShoppingAgent

common = dict(backend=your_backend, skills_dir=Path("shopping-agent/skills"))

agent = ShoppingAgent(
    **common,
    config=ShoppingAgentConfig(
        model="anthropic.your-served-model", memory_model="anthropic.claude-haiku-4-5"
    ),
    client=AsyncAnthropicBedrockMantle(aws_region="us-east-1"),
)
```